**Q: Non-lawyer here, with no counsel lined up. Where does the launch-review skill say to look for one?**

Start with the professional regulator's referral service, which the launch-review skill of the product-legal plugin in Anthropic's claude-for-legal repository calls the fastest starting point. The body depends on jurisdiction. In the US it is the state bar. For England & Wales the skill names the SRA or the Bar Standards Board. In Scotland, Northern Ireland, Ireland, Canada or Australia it points to the Law Society, and elsewhere to the jurisdiction's equivalent. This pointer is part of the attorney-review prompt shown to non-lawyer users before a launch can be cleared.